**Memo to an engineering manager: our Bedrock account's age is not a reason to defer**

You asked whether we can postpone the conversation-store rewrite because we began using Claude on Bedrock before August 31, 2026. I recommend against it.

**The risk.** Our Claude Opus 5.5 agent sends earlier thinking blocks back with each turn, and it also injects the current time into the system prompt. Claude's history-editing check can return a 400 when the system prompt, tool list or an earlier message differs from what it was when a thinking block was produced.

**What the date means.** We leave `prefix_mismatch_behavior` unset. For Claude Opus 5.5 on Bedrock and Vertex, the 400 that is possible in that state applies to accounts and projects whose first Claude use there fell on or after August 31, 2026. Older accounts such as ours might get it or might not. If we do, the remedy is identical to a new account's, so waiting saves no effort.

**If it fires before the rewrite,** we have two immediate options:

1. Strip and retry once. Delete the thinking block that the error names and every thinking block following it. If the history has `role: "system"` messages or two same-role messages back to back, delete all thinking blocks instead. Our agent sometimes queues two user messages in a row, so we need that second branch.
2. Resend with `thinking.block_binding.prefix_mismatch_behavior: "drop_block"` under beta `thinking-binding-controls-2026-08-01`, which Bedrock offers.

Both options rescue a failing request and leave the cause in place. The rewrite removes the cause by keeping the system prompt fixed and adding to the history without editing it.